**When a self-hosted Managed Agents client may execute a tool**

Seeing an `agent.tool_use` event is not enough reason to execute it. On `self_hosted` environments of Managed Agents (beta, Claude API), the client runs sandbox-routed tools itself, so the client must also respect permissions. Two conditions permit execution, and either one suffices. One is that a `user.tool_confirmation` has allowed the call. The other is that the call was already cleared, which shows as the value `allow` in its `evaluated_permission`.